**Q: We run our gateway and our authorization server behind one address. Can I register that address for both in Claude Tag?**

No. In Claude Tag's **Federated agent access**, a single address can't serve as a gateway and also as an authorization server's token endpoint or audience (the address the server's tokens name as their recipient). The reason is replay: a token sent to the gateway could be presented to the authorization server as a grant.

Both dialogs enforce the rule. **Connect an authorization server** rejects an address already connected as a gateway, and **Connect a gateway** rejects an address registered by a connected authorization server. Give each its own address, such as `https://gateway.example.com` for the gateway and `https://auth.example.com/oauth2/token` for the token endpoint.